Discovery is Phase 1 of the `/feature-dev` workflow in Anthropic's Feature Development Plugin, and its goal is to understand what needs to be built. The phase clarifies the feature request if it is unclear, asks what problem the user is solving, and identifies constraints and requirements. It then summarizes its understanding and confirms it with the user. In the README's example, `/feature-dev Add caching` leads to questions such as "What should be cached?"